`client.userProfiles()` in Java, `$client->userProfiles` in PHP, and `client.user_profiles()` in Rust are the non-beta ways to reach Claude Platform user profiles with Anthropic's SDKs. Call them when you need `enforcement_status` and `enforcement_actions`, the fields that show restrictions and bans on an end customer's profile. Their beta counterparts are `client.beta().userProfiles()`, `$client->beta->userProfiles`, and `client.beta().user_profiles()`. Some releases of those add a user profiles beta to the `anthropic-beta` header, and that beta leaves both fields out.